During code review at a greenhouse-automation company, a developer proposes deleting the branch that answers prompts. "Our server only looks at uploads," he writes, "so this is dead code."

The branch should stay. The server is the company's AI security server for Inference hooks, the Claude Enterprise feature, and it handles file checks, which are in beta. If it fails for a sustained period, the circuit breaker trips and enforcement stops. Anthropic then tests for recovery in the background, starting 3 minutes later, as long as no Inference hooks setting has changed. That test request is a prompt, not a file.

A files-only server must therefore still answer a prompt with a valid verdict; either allow or deny will do. Without that answer the breaker stays tripped after the server is healthy again, until someone turns **Enforce verdicts** back on by hand.